Which model and effort level cleared all ten insurance claims for the least money? In the saved run of "Cost Optimization on the Claude API," published in the Claude Cookbook on August 9, 2026, the winning setup in the sweep spent $500 and $494 per 10,000 tasks across two trials, roughly five cents a claim, while Opus without caching spent $2,906. Because agent loops vary from run to run, a local rerun can land elsewhere. The saved winner was Sonnet at medium effort with auto caching turned on.